**Q: Is `precondition` just the hash string? I was about to write `precondition=mem.content_sha256`.**

It's an object with two keys, not a bare string. When you update a memory in a Claude Managed Agents memory store (beta), set `type` to `"content_sha256"` and put the hash under a `content_sha256` key. The value comes from the memory object you already hold. In Python:

```python
client.beta.memory_stores.memories.update(
    memory_id=mem.id,
    memory_store_id=store.id,
    content="CORRECTED: Always use 2-space indentation.",
    precondition={"type": "content_sha256", "content_sha256": mem.content_sha256},
)
```

With this in place, the new content is written only if the stored content hash still matches `mem.content_sha256`, which keeps you from overwriting a concurrent write. Should the hashes differ, re-read the memory and retry against its fresh state.